**`organization_excluded` and `all_organizations_excluded` (400)**

`organization_excluded` and `all_organizations_excluded` are 400 error codes for Claude for Government tenant usage keys (beta). They appear when an Analytics API request covers excluded organizations, meaning ones whose own **Config** settings keep tenant usage keys from reading them. To read the other organizations, add `allow_excluded_organizations=true` or name them in `organization_ids[]`. With `organization_ids[]`, any organization you don't name, such as one created later, is left out without an error. To read every organization, choose **Must use this value** for **Tenant usage keys** on the tenant Config page and save.